**Q: Help, our gateway config for Claude Desktop still has `inferenceGatewayAuthScheme: "sso"`, and I heard it stopped working on October 7, 2026. Is everyone locked out?**

It depends on each device's version. Claude Desktop v2.26454.0 (2026-10-06) deprecated `inferenceGatewayAuthScheme: "sso"` in favor of `inferenceCredentialKind: "interactive"`, with no end date set. As long as `inferenceCredentialKind` is not set, v2.26454.0 and later keep reading the original spelling as `inferenceCredentialKind: "interactive"` after October 7, 2026.

The cut-off you heard about applies to releases earlier than v2.26454.0, which stop reading the `"sso"` spelling on that date. Devices on those versions are the ones to look at. The replacement to put in your managed configuration is `inferenceCredentialKind` with the value `"interactive"`.